**`other_tool_use_ids` on a `no_verdict` line**

`other_tool_use_ids` is a reason that can appear on a `no_verdict` line of the Claude Desktop diagnostic report after an Auto mode test through an LLM gateway. It means that verdicts, the model provider's decisions on Claude's actions, came back under IDs that none of the response's actions has. Fix it at the gateway by returning the provider's `tool_use` IDs unchanged. Each ID is the `id` of a `tool_use` content block, found in `content_block_start` streaming events or the `content` array of a non-streaming response.